**What Claude Tag does after an @-mention in a channel**

Claude Tag handles a channel @-mention in one of two ways, and both happen in a thread under the message. It either answers directly in that thread, or it starts a working session there. A working session is what Claude uses when the request needs investigation, tools, or a longer exchange, and the work is posted in that same thread.